Someone who wants to send Anthropic, PBC work they did not create has a defined route in the claude-code-playground project. They may submit it apart from any of their own original Contributions, giving full details of its origin. They also identify every license or other restriction on it that they personally know of; related patents, trademarks, and license agreements are examples, and other restrictions count too. This route is set out in section 7, "Third-Party Work", of the repository's Individual Contributor License Agreement v2.2.